Priya maintains a set of hooks for her team's Claude Code setup, and she suspects that the checks running before each file write are slow. So far she has timed them by adding timestamps to each script by hand.

Claude Code's OpenTelemetry traces (beta) include a `claude_code.hook` span for this. It appears only under detailed beta tracing, which needs both `ENABLE_BETA_TRACING_DETAILED=1` and `BETA_TRACING_ENDPOINT`. The pair belongs in the shell, user settings or managed settings, since project and local settings ignore it. Interactive CLI sessions also need an allowlisted organization, while Agent SDK and `-p` sessions don't.

On the span, `hook_event` gives the event type (`PreToolUse`), `hook_name` the full name (`PreToolUse:Write`), `num_hooks` how many matching hook commands executed, and `duration_ms` the wall-clock time for all of them. Priya should enable this for debugging only, never in production, because export volume is high.